An insurance company keeps cost centers and team names in its finance system and wants claude.ai projects to carry the same codes without manual entry.

Claude Enterprise project tags do this through the Admin API, in beta for eligible organizations. Each tag pairs a tag key, the category, with a value. The update request identifies tag keys by name, such as `cost_code`, and not by their `tkey_` IDs. In the Python SDK, with an Enterprise Admin API key that has `write:project_tags`:

```python
client = anthropic.Anthropic()

project_tags = client.beta.organization.apps.projects.tags.update(
    "claude_proj_01KGp4eZNug9ri4kE35RSppq",
    tags={"cost_code": "CC-4410", "team": "research"},
)
```

One call both sets new tags and changes existing ones. It returns a `project_tags` object holding `claude_project_id` and a `tags` map of all the project's tags after the change. The SDK adds the `ce-project-tags-2026-10-09` beta header.